**First "running" result followed directly by another result**

*I answered an async tool call with `status: "running"`, then appended another result for that call with no Claude response between the two. The Messages API says `each tool_use must have a single result`. Which one do I keep?*

Since the older block is the call's first running result, look at the newer one.

If the newer result is final, replace the pair with that newer result alone. If the newer result is also running, do the opposite: keep the first running result, remove the newer one, and send its output after Claude's next response.

Either edit removes the cause of this 400 error, which is two results for a single call with no response from Claude separating them in `messages`.